`credentials`, `config` and `profile` sit beside the key and token options as ways to authenticate an Anthropic SDK client on Claude API version `2026-10-21`. The full set for each of three languages:

- Python `anthropic` v2: `api_key`, `auth_token`, `credentials`, `config`, `profile`
- TypeScript `@anthropic-ai/sdk` v1: `apiKey`, `authToken`, `credentials`, `config`, `profile`
- C# `Anthropic` v13: `ApiKey`, `AuthToken`, `ClientOptions.Credentials`

These are alternatives within each list, and a client holds just one of them.